An organization using Claude on Google Cloud (Anthropic managed) can read its Messages API rate limits with a gcloud access token. The token, produced by `gcloud auth application-default print-access-token`, is sent in the `Authorization: Bearer` header, and the project is filled into the URL from `ANTHROPIC_GOOGLE_CLOUD_PROJECT`, with `global` as the location. After the `claudeOrganization/invoke` segment, the URL ends in `/v1/organizations/rate_limits`, the path of the beta List Organization Rate Limits endpoint.

```bash
curl https://claude.googleapis.com/v1/projects/$ANTHROPIC_GOOGLE_CLOUD_PROJECT/locations/global/claudeOrganization/invoke/v1/organizations/rate_limits \
    -H 'anthropic-version: 2026-10-21' \
    -H "Authorization: Bearer $(gcloud auth application-default print-access-token)"
```